**Briefing: inputs, research answers and paper requests in a Clinical Trial Forecast run**

*Subject.* Clinical Trial Forecast is a skill in the anthropics/life-sciences repository. Given a trial's NCT id, a question and a folder of source files, it returns a probability of success, a cited report and the simulation model behind the number. This briefing covers where a run keeps certain files and which ones it lacks.

*Supplied documents.* The documents a person provides are found in `sources/docs/`, with a listing in `sources/INDEX.tsv`. Should a prompt refer to any other folder of documents, that folder does not exist in the run.

*Research answers.* The Research phase saves its answers as `research/iterNN/qNN.json` and as `qNN.md`. The number check for an answer is kept beside the JSON file under the name `qNN.check.json`.

*A file that is absent.* Runs of this skill do not write `topics/<section>/SECTION.md`. One of the skill's prompts, the integrator prompt, acknowledges this in its own text, saying that the file "may not exist".

*Requests for papers.* The sub-agents follow the prompts and enter paper requests in the `paper_requests` field. The run does not forward those requests to anyone or anything. They are listed in the run's closing note, which is where a person looks to see which papers were requested.